**Finding out whether a memory version was redacted on Amazon Bedrock**

An application working with memory stores in the beta Claude API on Amazon Bedrock cannot rely on an error to spot a redacted version, since fetching one succeeds. A memory version is a single recorded change to a memory, delivered as a `BetaManagedAgentsBedrockMemoryVersion` object. To learn whether that version has been redacted, the application reads the object's `redacted_at` field.